Adding a Claude Enterprise member to a second, more restrictive group doesn't take any access away from them. As long as they remain in a broader group whose role grants a capability, they keep that capability, because permissions from all of a member's groups are combined and a single grant is enough. This way of resolving multiple group memberships is known as the union rule.